Solar installers compare panels using manufacturer datasheets, where the key information sits in performance curves and dimension drawings. A quoting app's developer screenshots each page, runs text recognition separately, and stitches the pieces into a prompt.

PDF support in the Claude API replaces that pipeline. It processes PDFs to analyze both the text and the visual content within documents, so the datasheet can be sent as a PDF with its curves and drawings intact.

The feature arrived in three steps. On November 1, 2024, it was added for the new Claude Sonnet 3.5. On November 13, 2024, it was extended to all Claude Sonnet 3.5 models. On December 17, 2024, it became available without a beta header. An older sample that sends a beta header for PDFs reflects the period before that last date.